**A conversation about the last stage of an MCP tunnel repair**

A new platform engineer had just redeployed a Claude Enterprise MCP tunnel with a corrected ID and asked a colleague what remained.

"Five steps, in a fixed order," the colleague said. "The setup tokens you got for the correct tunnel are revoked first. Second comes a comparison of certificate authority (CA) fingerprints, and third, revoking credentials on the wrong tunnel. Fourth, on Helm, the old connect token Secret is deleted if you replaced it. Argo CD settings are restored fifth."

"Do all five apply to me?"

"The first always does. The second and third depend on whether some other tunnel was involved, which is what 'wrong tunnel' means."

"What counts as involved?"

"Any one of three things. Your install or a host you added used that tunnel's ID or tokens, setup ran for that tunnel, or that tunnel lists the CA. If none is true, go from step one to step four."

The engineer had pasted another tunnel's ID, so both steps applied. "Could I have an Owner revoke the CA on both tunnels and start clean?"

"No. This cleanup revokes a CA on the wrong tunnel and nowhere else. The moment a CA is revoked, every install still using it fails its requests, and that lasts until an Owner adds the CA again or you replace it. On the wrong tunnel, too, a CA or token stays if one of its installs still uses it."

The colleague added one limit: on a research preview tunnel, recognizable by a **Beta** badge, a **Beta token** or a missing **Connect tokens** section, the procedure holds only on release 3.0.0 or later.